A developer pressing against input-token rate limits on the Claude API can gain effective throughput by making sure shared prefixes stay cached through pauses. On most models, tokens read from cache are left out of the input-token limit, so the savings go beyond price. Haiku 3.5 is documented as not receiving this treatment. The feature that supplies the headroom is prompt caching, specifically its cache reads, which happen only while an entry is still alive.